**`--disallow-tools` and `disallowed_tools` in Claude Code plugin evals**

`--disallow-tools` is an option of `claude plugin eval`, the Claude Code command that runs a plugin against a suite of test cases and scores the results. It takes one or more exact built-in tool names and removes those tools from every case in the run. The per-case counterpart is the `disallowed_tools` field: a tool listed there is removed from that one case only. Removing tools this way requires Claude Code v2.1.299 or later. Because `--disallow-tools` accepts a list, put the target (such as `.`) before it, or the target is read as a tool name.